`system=None` is not accepted by the Claude API. The `system` parameter of `client.messages.create` carries the system prompt, the string that guides how Claude responds, and Python code must include the parameter only when a prompt is actually provided. A conditional on a parameter dictionary handles this:

```python
if system:
    params["system"] = system

message = client.messages.create(**params)
```

When `system` is `None`, the key is never added to `params`, so it is left out of the request.